# Review: System Prompt for a Claude Coding Agent

**Under review:** the instructions for an agent in which Claude edits a project's code. The first task is adding an `/items` route to `main.py`.

```text
Make the code change the user asks for, then report that it is done.
```

**Comment 1: nothing tells Claude to read the file first.** Before Claude can modify code, it needs to understand what is in the file now. This is "reading before writing", the file-operation form of environment inspection, which means having Claude observe its environment instead of working blind. Plenty of developers skip this step when building agents because it seems too obvious to mention, but it is critical.

**Comment 2: the order of operations matters for this task.** A good run looks like this: Claude reads the 31 lines of `main.py`, learns the current structure, and then updates the file with 5 additions that create an `/items` route returning items. The initial read prevents errors and makes sure the new route fits properly with the code already there.

**Comment 3: the prompt goes from edit to report with no check.** Every action an agent takes should be followed by some form of verification or inspection confirming that the desired outcome was achieved. An edit is an action like any other.

**Suggested change.** The system prompt is a place where you can direct Claude to inspect its environment, so both fixes can go there:

```text
Read a file's current contents before modifying it.
Make the code change the user asks for.
After the change, verify that the desired outcome was achieved
before reporting that it is done.
```